Text that counts as 10,000 tokens on a Claude model released before the 4.7 generation comes to roughly 13,000 tokens on newer ones, even though not a word has changed. The increase of about 30 percent comes from a newer tokenizer. Claude 4.7 and later models use it, and so does Claude Mythos Preview, whose model ID is `claude-mythos-preview`. The 30 percent figure is approximate, not an exact conversion factor.